**Benefits of three-layer progressive discovery in MCP hosts**

The three-layer progressive discovery pattern, in which a model searches a catalog, inspects one tool's definition and then executes the tool, gives Model Context Protocol (MCP) hosts two benefits. It reduces token usage dramatically, since only the needed definitions are loaded. It can also improve tool selection accuracy, because the model focuses on a few relevant tools rather than scanning hundreds of irrelevant ones.